**Starting triage without watching the dashboard**

A team does not have to assign someone to keep checking the Claude Security dashboard for newly reported vulnerabilities. The news can instead reach the team in tools it already uses, such as Slack or Jira, so that triage begins from there. Claude Security is the codebase scanning feature offered in beta to Claude Enterprise accounts. The alerts come from webhooks, which you create in its settings and wire into those tools to carry new-finding events.